The biggest risk to a product roadmap is its dependencies, such as a feature that needs another team's work or has to wait until a different feature ships. Claude is therefore told to bring them into view explicitly. That ranking of the risk, and the instruction that goes with it, is the position of the roadmap-update skill in Anthropic's product-management plugin.